A special education co-teacher finds that students with large handwriting run out of room on the practice sheet. He wants bigger answer areas but is happy with the plan and does not want it touched.

Under Step 5d of Anthropic's `k12-lesson-plan-creation` skill, a change aimed at one document stays in that document. The skill's two examples are "more workspace on the worksheet" and "add a column to the observation grid". His request matches the first, so Claude is told to confine it to the worksheet and leave the lesson plan and observation template as they are. This differs from edits to content registered in `shared` within `lesson.json`, the lesson's common baseline file. A problem, the exit ticket or vocabulary held there is edited once, and every document that pulls it follows identically.